**Q: Does Claude Code call my `apiKeyHelper` script on every single request? I'm worried about how often it hits our token service.**

No. `apiKeyHelper`, the setting that runs your command to produce the credential for model requests, has its output cached. Claude Code reruns the command after the cache lifetime, which is five minutes by default. To use a different interval, set `CLAUDE_CODE_API_KEY_HELPER_TTL_MS`.

The timer isn't the only trigger. Claude Code can also rerun the command sooner, for example when a request to the Anthropic API fails with `401` or `403`. That early rerun applies only when the helper's output is the credential Claude Code sends and `ANTHROPIC_AUTH_TOKEN` isn't set.